A technical writer has Claude Code reorganizing a large docs repository on his laptop and watches from a tablet propped beside the sofa. He wonders whether the tablet shows a stale copy, especially during a long session or after he wipes the chat at the keyboard.

The tablet is connected through Remote Control, which makes claude.ai/code or the Claude app a window into a Claude Code session running locally. A connected device shows the conversation in the terminal as it happens.

That includes two events beyond ordinary messages. While Claude Code compacts the conversation, connected devices show the progress and then mark where the conversation was compacted. And when he runs this in the session:

```text
/clear
```

the conversation resets on connected devices too, so the tablet does not carry on displaying the old exchange.